# How to check eligibility and create an EFS user profile (Python SDK, Amazon Bedrock platforms)

A platform offering Enterprise Frontier Safeguards (EFS) to its end customers on Amazon Bedrock attests to each customer's eligibility separately. The attestation is part of a user profile, which identifies the end customer to Anthropic.

**1. Get the newest eligibility list.** The check works as it does on Claude Platform. This beta call in the Anthropic Python SDK prints the list ID, which starts with `elst_`, along with the file's size and hash:

```python
client = anthropic.Anthropic()

page = client.beta.user_profiles.eligibility_lists.list(
    policy="efs_edc_20261119",
    limit=1,
)

for version in page.data:
    print(version.id, version.file.size_bytes, version.file.sha256)
```

**2. Look for the customer.** Download the list to your own systems and search it. Your Anthropic account team has a script for this. Ask them if the customer isn't on the list.

**3. Create the profile and attest.** Pass the list ID from step 1 and the beta `platform-efs-attestation-2026-11-05`:

```python
profile = client.beta.user_profiles.create(
    name="Example Co",
    policy_attestations={
        "efs_edc_20261119": {
            "type": "list",
            "eligibility_list_id": "elst_011CZkZEw1jJdr7oATSiWoB2",
        },
    },
    betas=["platform-efs-attestation-2026-11-05"],
)

print(profile.id)
```

Store the ID, which starts with `uprof_`.

**4. Wait for approval.** Anthropic has to approve the profile before you go on to create the customer's Bedrock project. With `profile_id` holding the stored ID, retrieve the profile:

```python
profile = client.user_profiles.retrieve(profile_id)

print(profile.programs)
```

Continue once `programs.efs.status` is `active`. The C# and Go SDKs call this field `Programs.Efs.Status`.